During a device trial, a clinic technician finds that a study unit has stopped working as intended and is about to throw it away. Anthropic's clinical trial protocol skill gives a reason to keep it. A device malfunction is one of the events of special interest, the intervention-specific events that require special monitoring. All such events are reported to the sponsor within 24 hours and managed by the protocol-specific algorithms, with the dose modifications in Section 7.2 as the reference. For devices the rule is tighter: malfunctions are reported immediately to both the sponsor and the manufacturer, and the device may have to be returned for analysis. The site also documents a detailed description of the event, its management and its outcome.